**First time trying tool search. After Claude searches, do I make another API call before it can use what it found?**

An extra round trip isn't needed there. With the Claude API's tool search tool on Claude 4.5 and later models, one assistant response can contain text, the search call (`server_tool_use`), its results (`tool_search_tool_result`) and the call to the discovered tool:

```json
{
  "type": "tool_use",
  "id": "toolu_01XYZ789",
  "name": "get_weather",
  "input": { "location": "San Francisco", "unit": "fahrenheit" }
}
```

Such a response ends with `stop_reason: "tool_use"`, and that is your turn. Run `get_weather` yourself, then send a `tool_result` for `toolu_01XYZ789`, the same way as in standard tool use. Don't answer the search call's `srvtoolu_...` ID.